**We mount a memory store on the session. During a workflow run, do the workers see it, and do they see each other's chats as well?**

They see the files but not the chats. All threads of a workflow run in Claude Managed Agents (beta) work inside the session's sandbox, so they operate on one set of files, and the files of a memory store that the session mounts are part of that set. Conversation history is separate: every thread keeps its own.

Credentials come from the session too. An inline agent, which is an agent that the workflow defines itself, uses its MCP servers with the credentials that the session resolves for those servers.